**Q: I'm curious how far people have pushed Meridian Connector for QuickBooks. Has anyone tried something really ambitious with it?**

The author of the plugin's listing on the Claude marketplace reported one such attempt. After naming everyday uses, such as creating journal entries and bulk-creating invoices, the author wrote that the craziest use case they had tried was "Clone the contents of QBO A into QBO B", and that it worked. QBO is short for QuickBooks Online, the accounting product that the connector lets Claude read from and write to. The result is the author's own account of a personal try with Meridian Connector for QuickBooks, and the listing gives no further detail about how the clone was done.